# Troubleshooting: HTTP 403 from Claude Tag List Bundle Credentials

**Symptom.** A request to the Claude API's beta Claude Tag endpoint `GET /v1/organizations/claude_tag/bundles/{bundle_id}/credentials`, which lists the credentials a Bundle holds, fails with status 403.

**The status alone does not identify the error.** This endpoint has four specific error codes, and all four arrive with HTTP status 403:

| Code | HTTP status |
|---|---|
| `api_key_scope_missing` | 403 |
| `claude_tag_writes_not_enabled` | 403 |
| `compliance_configuration_restricted` | 403 |
| `organization_level_scoped_api_key_required` | 403 |

**Read the response body.** The code is the value of `error.details.error_code`, nested under `error` and then `details`. Piping the response through `jq` extracts it:

```bash
curl -s https://api.anthropic.com/v1/organizations/claude_tag/bundles/$BUNDLE_ID/credentials \
    -H 'anthropic-version: 2026-10-21' \
    -H 'anthropic-beta: experimental-claude-tag-2026-10-21' \
    -H "Authorization: Bearer $ANTHROPIC_API_KEY" \
  | jq -r '.error.details.error_code'
```

A log line that records this value tells `api_key_scope_missing` apart from `organization_level_scoped_api_key_required`, which a log of the status code cannot do.

**If the failure matches none of the four.** Like any method of the Claude API, List Bundle Credentials can also return the general HTTP errors. An error handler needs a branch for failures outside the list above.

**When reproducing the problem.** The headers `anthropic-version` (a string) and `anthropic-beta` (an array of AnthropicBeta values) are both optional on this endpoint. The reference call sends `anthropic-version: 2026-10-21` and `anthropic-beta: experimental-claude-tag-2026-10-21`, as the command above does, so it makes a good baseline to compare a failing request against.